**Briefing: Anthropic's "Claude Code for Service Delivery" webinar**

*What it is.* "Claude Code for Service Delivery: Learn from Boris Cherny, Head of Claude Code" is an Anthropic webinar offered on demand through claude.com. Its intended audience is professional services delivery teams, the groups that carry out project work for clients.

*Who leads it.* Boris Cherny, Head of Claude Code at Anthropic, leads the session. Anthropic's page for the webinar describes him in two ways: as "the inventor of Claude Code" when inviting people to join, and as "the founder of Claude Code" when describing the question period. Two other Anthropic speakers are featured with him: Janak Sevak (Applied AI) and Katey Gama (GTM, Industries).

*What is shown.* The session includes live demonstrations of Claude Code powering real modernization workflows, meaning projects that move older systems onto newer platforms. The named example is COBOL-to-cloud migration, in which software written in the COBOL programming language is moved to the cloud. Anthropic says these migrations "compress months into weeks." That timescale is Anthropic's own description of the workflows being demonstrated.

*How the time is divided.* Alongside the demonstrations, the webinar sets aside dedicated time for Q&A with Cherny, which Anthropic presents as a chance to hear the latest on Claude Code from him directly.